A video production company has an agent that orders stock footage. Its status board shows a job as active, yet one purchase has been waiting for a reply since morning. The developer's sweep missed it because the sweep inspects only stopped jobs.

Claude Managed Agents (beta) has two conditions under which this happens. With workflow runs open, or in a session with async tools, a tool call can wait for your answer while the session stays `running`. A `running` status therefore does not prove that nothing is pending.

Two changes fix the board. First, the application answers each call when its event arrives, without waiting for the session to go idle. Second, if the sessions use async tools, the scheduled check that lists sessions looks at `running` sessions as well as idle ones, searching for calls that wait for an answer.